Bronto describes itself as an observability data platform built for petabyte scale. In its Claude marketplace listing, Bronto claims sub-second search across 12 months of always-hot retention, with "no rehydration, no waiting on archives." These figures are Bronto's own description of its platform. The listing presents them to introduce a connector that gives Claude direct access to a user's live telemetry in Bronto.